A freelance developer named Tomasz looks after four client sites, and no two are built the same way: one uses Vue, one Angular, one Svelte, and the oldest is plain JavaScript with no framework. Each client now wants a formatted-text editor, and he wonders whether a single helper can cover all four.

The CKEditor plugin for Claude, found in the Claude plugin marketplace on claude.com, is meant to. According to its listing, it gives guidance for setting up CKEditor 5, a rich-text editor, in vanilla JavaScript and in popular frameworks, including React, Vue, Angular, Next.js, Nuxt and Svelte, and the list ends with "and more". All four of Tomasz's sites fall within the named cases. For each one he asks Claude to add CKEditor 5, adapting a suggested prompt such as "Add CKEditor 5 to my React app" to the framework in question.